**Unattended runs and the plan mode prompt change**

A cloud scheduled task, a Desktop scheduled task that no one has joined, and a `-p` or Agent SDK run where nothing is able to answer a permission prompt share an exemption in Claude Code. So does a session that moves into plan mode straight from auto mode. All four fall outside the change dated February 16, 2027, which in v2.1.348 or later can swap the auto mode classifier's review for permission prompts during planning. The exemption is lost if plan mode is entered from `dontAsk` mode.